**Q: I'm running one prompt at low, default and max effort in Claude Code. Can I do all three and then pull the token numbers at the end?**

No, because `/usage` reports only the session you are in, so you record the numbers one run at a time. When Claude hands the work back, run:

```
/usage
```

Find the session's token total and write it down; other parts of that screen vary by plan. Then close the session:

```
/exit
```

After exiting, launch a fresh session in a new empty folder at the next effort level, paste the same prompt, and repeat both commands. Three runs give you three token totals, and you line them up yourself to see what each level spent.